Publishing family pedigrees, releasing personally identifiable information to third parties, and sharing data or samples with other researchers are topics a trial protocol can address. For pedigrees, the plan should describe measures that minimize the chance of identifying specific families. Extra confidentiality protections, for example use of a certificate of confidentiality, can be discussed as well. These are suggested inclusions in Section 10.1.3, Confidentiality and Privacy, of FDA-Clinical-Protocol-Template.md in the clinical-trial-protocol skill of anthropics/healthcare.